**As I understand it, Bondery's get-to-know skill works from the information already in Bondery. Correct?**

Yes. In the Bondery plugin for Claude, get-to-know does deep research on one person before you meet them, using what Bondery holds. Its research covers three things: what the person does, what you have in common with them, and who you both know. The skill is read only, so it draws on your Bondery records without editing them. It differs from the plugin's catch-up skill, which briefs you on one person before a meeting, a call or a catch-up.